A consultant is about to send a revised Word proposal back to a client and wants evidence that every requested edit landed. The docx skill, an example Claude skill from Anthropic's November 2025 article on how to create Skills, uses the converter pandoc at both ends of its redlining (tracked-change review) workflow. At the start, Claude gets a markdown version with tracked changes preserved:

```bash
pandoc --track-changes=all path-to-file.docx -o current.md
```

For final verification, Claude converts the packed document the same way and searches the result:

```bash
pandoc --track-changes=all reviewed-document.docx -o verification.md
grep "original phrase" verification.md  # Should NOT find it
grep "replacement phrase" verification.md  # Should find it
```

The original phrase should be absent and the replacement phrase present. The skill also has Claude check that no unintended changes were introduced.